**Q: All I need is name, email and date from the user. I'm guessing a custom MCP widget is overkill for that?**

Your guess matches the advice in Anthropic's `build-mcp-app` skill. It says to check whether MCP elicitation covers the need before building a widget, and to use elicitation if it does. Elicitation is spec-native, needs zero UI code and works in any compliant host.

A flat form with name, email and date is one of three cases where the skill marks elicitation as suitable and a widget as overkill. The other two are a yes/no confirmation and picking from a short enum. For more on the mechanism, the skill points to `../build-mcp-server/references/elicitation.md`.